Automatic caching is the one-field form of Claude prompt caching. A Messages API request includes `cache_control` once, at the top level of the body, and no content block needs a marker:

```json
{ "cache_control": { "type": "ephemeral" } }
```

The system then sets the cache breakpoint, the point up to which the prompt prefix is cached, on the last cacheable block. Every platform offers it apart from Amazon Bedrock (`bedrock-runtime`). There the top-level field produces a 400 error, and `cache_control` has to go on individual blocks as explicit cache breakpoints.